`/digest` is a command in Enterprise Search, the Claude marketplace plugin that searches across a company's tools. It generates activity summaries covering either a day or a week. According to the plugin's listing, the summaries are grouped by topic, and action items and decisions are highlighted in them. The command is written as follows:

```
/digest
```